**Q: We review our normal services by reading the code paths. Why does my security team say an agent built on the Agent SDK is a different kind of risk?**

Your team has a point. Claude Code and the Agent SDK can execute code, access files, and interact with external services on your behalf. Traditional software follows code paths decided in advance, but these tools generate their actions dynamically from context and goals. That flexibility is what makes them useful, and it also means the content they process can influence what they do. That content includes files, webpages, and user input. This kind of influence is sometimes called prompt injection. So in your review, count the material the agent reads as something that can shape its actions.